**Q: Unity's plugin for Claude Code only helps with UI and 2D, right? Nothing for purchases or multiplayer?**

No, the coverage is wider than that. The skills in Unity's official plugin for Claude Code do include UI and 2D, but the plugin's listing on the Claude marketplace names six areas in total:

- UI, in both uGUI and UI Toolkit
- 2D and tilemaps
- In-app purchases
- Localization
- Multiplayer
- Shader Graph

In-app purchases and multiplayer, the two topics you asked about, are both on the list, along with localization and Shader Graph. These areas fall under the plugin's stated focus on game development, monetization, and performance optimization.